**A namespace quota review before a wind-farm agent gets its spreadsheets**

The platform team at a wind-farm operator runs self-hosted Claude Managed Agents with sandboxes on Kubernetes. Analysts want the agent to open turbine spreadsheets and hand back maintenance schedules as files, and the cluster owner asks what this will do to pod limits.

The feature involved is file copying, part of the Files API, which is in preview on self-hosted servers. Copying places attached files in a sandbox and carries the agent's outputs back out. On Kubernetes, an extra container in every sandbox pod does this work, and the container raises that pod's limits by 0.5 CPU and 128 MiB of memory. Because each pod gets its own container, 20 sandbox pods add 10 CPUs and 2,560 MiB to the total limits.